"Can I change my seat on tomorrow's flight?" a flyer types. The Claude-based tool builds its answer only from flight data, airline policies, and that flyer's bookings, then checks the answer against them before showing it. When the flyer next asks for a poem, the tool declines. Free wording is accepted, but the output stays limited, and so Claude Platform, which classifies offerings by what end customers can do, treats this airline support assistant as non-promptable and not promptable.